So that the same question works no matter where a health record originated, records can be normalized after they are retrieved. That is the approach described for a Claude marketplace connector whose records come from major payers, from provider organizations and from health information networks. The connector is Flexpa, built by the health data interoperability company of the same name.